Stage managers using a theater lighting-cue assistant sometimes edit an old message, and the request to Claude Opus 5.6 gets a 400 error. The developer's workaround catches the error, deletes all of Claude's saved reasoning and retries blindly.

The Claude API has a setting for this choice. Claude Opus 5.6 has preserved thinking, under which a prefix check confirms that `system`, `tools` and earlier messages still match what came before each thinking block. For a request that fails the check, `prefix_mismatch_behavior` picks between two outcomes: the request gets a 400 error, or the API drops the failing thinking blocks. Dropping has a cost, so it doesn't replace keeping the history unchanged.

To see what happened, read `input_transformations` in the response. It lists the thinking blocks that the API dropped or let through.